**Claude Code file tools still blocked after a settings edit**

If Claude Code's file tools go on blocking reads outside the working directories after you deleted the setting behind the block, the open session is behaving as designed: a mid-session removal doesn't release it. Check all of your settings files, because the key has to be gone from each one that sets it. After that, every running session needs a restart. The key to look for is `permissions.blockReadsOutsideWorkingDirectories`.